**Q: I came across something called PR Review Toolkit. What is it, exactly?**

PR Review Toolkit is a plugin listed in the Claude plugin marketplace on claude.com. It is a suite of six specialized agents built for thorough reviews of pull requests, the proposed code changes that the "PR" in its name refers to. The review work is divided among the six agents, each of which handles one aspect of code quality. The marketplace listing describes it as "Comprehensive PR review agents specializing in comments, tests, error handling, type design, code quality, and code simplification".